With signing close, a tired junior lawyer named Callum receives a finished grid of supply agreements and asks his supervisor whether he can now leave the contracts themselves unopened.

He cannot, according to the skill that built the grid. The `tabular-review` skill in the corporate-legal plugin of Anthropic's claude-for-legal repository says of itself: "This is not a tool that lets you skip reading; it's a tool that makes reading faster." It does not replace reading the documents. It tells the lawyer where to look.

The speed comes from the evidence trail. Each cell holds a value, a state, a verbatim quote and a location, so Callum can go straight to the cited clause. Cells marked `unclear` or `needs_review` are colored yellow in the spreadsheet, which shows him where the extraction was uncertain. Even the answered cells count as leads until he verifies them.